**`tool_removal` takes a reference**

A `tool_removal` block withdraws a tool from a Claude Messages API conversation, starting at the `role: "system"` message that contains it. Its `tool` field is a reference even under the `inline-tools-2026-09-15` beta, where `tool_addition` blocks may carry full definitions. Removal isn't permanent: the tool can be defined again or re-offered later. Tool changes run on models that support mid-conversation system messages, such as `claude-opus-5-6`.

```json
{
  "role": "system",
  "content": [
    {
      "type": "tool_removal",
      "tool": {"type": "tool_reference", "name": "get_weather"}
    }
  ]
}
```